**A pull request showed up in our repo with the Claude GitHub App as the author. How do I find out where it came from?**

Follow the link on the pull request. When Claude Tag acts as itself on code, its commits and pull requests show the Claude GitHub App as the author, and each one links back to the Slack thread it came from.

In Slack, Claude posts as the Claude app, and its work happens in threads that anyone in the channel can read, so channel access is enough to review the conversation behind the change. This attribution applies when Claude acts as itself. A channel task that uses a member's personal connectors runs with that member's permissions and is recorded under that member's name instead.